Microsoft Foundry (hosted on Anthropic) supports on-demand compaction as a beta feature of the Messages API. On-demand compaction means sending a conversation with the `compaction` parameter so that Claude returns a summary in place of a reply. On this Foundry hosting option it runs on Claude Fable 5.2, Mythos 5.2, Fable 5.1, Mythos 5.1, Fable 5, Mythos 5, Opus 5.6, Opus 5.5, Opus 5, Opus 4.8, Opus 4.7, Opus 4.6, Sonnet 5.6, Sonnet 5.5, Sonnet 5, Sonnet 4.6, and Haiku 5.5.